Jotform App Builder's listing in the Claude marketplace names a wide range of apps that the connector can be used to create. Among them are internal tools, team workspaces, CRM apps, event apps, school apps, customer portals, employee onboarding, event registration, booking systems, product catalogs, service directories, membership communities and business dashboards. The listing presents these as examples of use cases for no-code apps built in Claude.